**I've used Copilot Money for a while and noticed they now offer a connector for Claude. Why would a finance app want my data showing up inside an AI tool at all?**

Copilot Money gives its own reason on its Claude marketplace listing: "We believe people should be able to see their own financial data wherever they choose, and this connector makes that seamless." The company presents the connector as a way of acting on that belief, letting a user look at their Copilot Money data from inside Claude instead of only in the app. The word "seamless" is Copilot Money's own description of its connector.